**Q: We're a vendor and have built an integration on Claude's Compliance API. Is there a way to join the partner network?**

There is. Anthropic's May 21, 2026 announcement of Claude's security and compliance integrations invited security partners to apply to join the network. The invitation is addressed to security, compliance or IT platforms that have built a Compliance API integration, which describes your situation. The Claude Compliance API is the interface that gives enterprise security and compliance teams programmatic access to Claude conversation content and activity events. The announcement introduced 28 integrations, and an update to it said that the number had grown to over 100.